`XDG_CONFIG_HOME=$PWD/state/openshell/config` is the setting that lets a Linux user of Anthropic's openshell-policy quickstart skip the ops container, the tools container otherwise reached through `scripts/ops`. It makes the OpenShell CLI and agentpolicy (the quickstart's policy code) find the gateway that `make gateway-up` registered.

```sh
XDG_CONFIG_HOME=$PWD/state/openshell/config
```

On Linux the host shares the network of the containerized NVIDIA OpenShell gateway. With the OpenShell CLI and prover installed on the host, the `make` targets run as they are.